Lena leads a small team and has to pick who will prototype a connector that lets Claude fetch live data. One candidate finished an introductory Rust course last month and has written only synchronous command-line programs.

The natural starting point is the Model Context Protocol (MCP) tutorial "Build an MCP server", revision 2026-07-28. It builds a weather server with two tools, `get_alerts` and `get_forecast`, and connects it to Claude for Desktop. Tools are functions that the model can call with user approval.

The Rust version of that tutorial assumes familiarity with three things: the Rust programming language, async/await in Rust, and LLMs like Claude. Lena's candidate has the first but not the second, so some practice with async/await in Rust should come before the tutorial. The Python version of the same tutorial lists only Python and LLMs like Claude as prerequisites.